AWS, Google Cloud, Azure, and other third-party platforms are all excluded as places to spend the credits from Anthropic's program for early-stage founders. A founder asking whether those credits carry over to a cloud provider gets a plain no from Anthropic. The first-party Claude API, reached through Claude Console, is the sole service covered by Claude Startups credits.